**`anthropic.usage.compaction.input_tokens` and `anthropic.usage.compaction.output_tokens`**

These two OpenTelemetry attributes matter when you count tokens from Anthropic SDK spans and the Claude API compacts a request's context. In that case, add them to `gen_ai.usage.input_tokens` and `gen_ai.usage.output_tokens` from the same span. The span in question is `anthropic.messages.create` with the kind `CLIENT`. It belongs in a token total only for requests that have no API spans, so that each token is counted once.